If an agent's download from an unlisted host fails after you enable the egress gateway in self-hosted Claude Managed Agents, two limits explain it. All internet traffic from sandboxes has to pass through the `cma-egress` proxy, and the proxy contacts only the hosts that you have named. Name the missing host by its exact public hostname, since wildcards aren't allowed, in the server's `egress.allowed_hostnames` setting.